When an MCP server shipped by a Claude Code plugin does not connect, it may have been skipped on purpose. Since version 2.1.71 (March 7, 2026), a plugin's server has been left out if its command or URL matches one the user configured manually, which avoids doubled connections and tool sets. These suppressions are listed in the `/plugin` menu.